A developer at a staff-rostering software company is asked to give two engineers view-only access to the security review in claude.ai. He opens a custom role's **Admin permissions** tab and finds no setting for it. The organization is on a HIPAA-ready Enterprise plan.

The plan explains the gap: the **Security posture** row is not available in organizations on a HIPAA-ready Enterprise plan. That row is where **Can view** and **Can manage** live, so neither limited level can be granted.

Without the row, only three roles give access to the Security posture page: **Owner**, **Primary owner**, and a custom role with **Owner access**. Each of them can see the page, attest, clear attestations, and turn the page off and on, so the engineers would get far more than viewing. A custom role also requires the **Custom** role type on the Members page.